**Q: Which questions come up at the fair-use gate in `/ip-legal:takedown --send`?**

The gate in the ip-legal takedown skill, from Anthropic's claude-for-legal repository, covers four factors before a DMCA notice is drafted. Purpose and character asks whether the use is commercial or transformative, and whether it is criticism, comment, news reporting, teaching, scholarship or research. Nature of the copyrighted work asks whether the work is factual or creative, and published or not. Amount and substantiality asks how much of the work is used and whether that portion is the heart of the work. Effect on the market asks whether the use substitutes for the original or harms a derivative market. The user gives a read on each factor, then an overall conclusion.